`max_tokens` differs from a task budget in both scope and force, although each one counts tokens on the Claude API. In scope, `max_tokens` covers one response, while the task budget is an allowance that spans the whole agent loop. In force, `max_tokens` is a hard stop that the API applies and the model cannot see, while the budget is a visible count for the model to pace itself against, with no enforcement behind it.